**The known-implementations list for a Beta MCP extension**

The known-implementations list is a public record that Extension Maintainers SHOULD keep for a Beta Model Context Protocol (MCP) extension, under SEP-3392 (Extension Lifecycle, created 2026-09-25). It covers the implementations that the maintainers know of and the feedback received from them. The list serves as the evidence for the extension's next stage, and a SEP that moves the extension to Stable uses it to show real use.